**Is the `^` in `^/docs/` optional in a Claude Tag domain entry? I see people write plain `/docs`.**

The two mean different things. Items in `path_patterns` are RE2 regular expressions that can match at any position in the path, and `^` ties a pattern to the start.

- `/docs` matches `/docs`, but also `/docs-old` and `/private/docs/plan`.
- `^/docs/` matches paths under `/docs/` and leaves out `/docs` itself.

```json
{"match": {"hosts": ["example.com"], "path_patterns": ["^/docs/"]}, "action": {"type": "allow"}}
```

The comparison uses the request's decoded path with the query string left off, so a pattern can't select on query parameters. The Claude Tag API is in beta, for Claude Enterprise organizations only.